Deshawn keeps a checklist taped to his monitor. The first item reminds him to move back into the right git worktree, a separate checkout of his repository, after picking up yesterday's Claude Code session. The second reminds him to reinstall the team's plugin whenever a colleague pushes an update to it.

Claude Code 2.1.81, released March 20, 2026, took over both tasks. Resuming a session that had been in a worktree switched back to that worktree. Ref-tracked plugins, those that follow a git ref, began to re-clone on every load to pick up upstream changes.

Deshawn resumes his session with `--resume` and lands in the worktree where it was running. The plugin refresh applied to ref-tracked plugins, so he confirms that the team's plugin tracks a ref before he drops the second item.